**Briefing: Anthropic's Office Hours interview with DoorDash**

**The series.** "Office Hours with Boris Cherny" is an interview series from Anthropic. Cherny, the creator of Claude Code, speaks with technical leaders about what is changing for their teams. Topics range from how those teams build with Claude Code to organization design and the workflows that are shifting as a result.

**The installment.** The episode titled "Building the case for leaders who ship with DoorDash" is a Q&A with Andy Fang, co-founder and CTO of DoorDash.

**Scale of adoption.** Anthropic's introduction to the Q&A states that Claude Code runs across the entire company at DoorDash and that all 4,000 employees have Cowork.

**Themes.** The introduction lists three subjects that Cherny and Fang discussed:

1. Giving everyone tokens to experiment.
2. Landing projects in 3 to 5x less time.
3. Why leaders have to play with the tools themselves.

**The guest's own story.** Fang's career supplies the example behind the title. He said that in 2013 he was writing all of DoorDash's code directly himself, in a dorm room at Stanford. As the company scaled, he stopped coding. By his account he returned to the production code base only after he began using Claude Code, the coding agent he now relies on. The Q&A highlights the point in a pull quote attributed to him: "It wasn't until I was using Claude Code that I was shipping production code again. I had a major comeback."